**Max number of workspaces per org on Claude Platform? Planning one per tenant for custom Skills.**

The default ceiling is 1,000 workspaces for each organization. That number matters for your design because the workspace is what isolates custom Agent Skills (the instruction and script bundles you upload through the Skills API), and a multitenant platform should give every tenant a separate one. With a workspace per tenant, the default covers at most 1,000 tenants. When tenant isolation calls for more than 1,000 workspaces, contact your account team about it.